A command sandboxed on Linux must not create a user namespace, because its creator could remove the read-only bind mounts that enforce write denies. Anthropic Sandbox Runtime (srt) normally blocks this through its seccomp helper. When that helper is absent (`allowAllUnixSockets` is on, or the architecture has none), srt uses a narrower substitute that rejects only new user namespaces, with `ENOSPC`, `No space left on device`. The substitute works on bubblewrap 0.8.0 or newer that is not setuid, with `enableWeakerNestedSandbox` off; otherwise namespaces go unlimited and one warning per process is logged. It is bubblewrap's `--disable-userns` option.